**`ANTHROPIC_DEFAULT_HAIKU_MODEL` and row summary cost**

`ANTHROPIC_DEFAULT_HAIKU_MODEL` sets the model that writes row summaries in Claude Code's agent view (`claude agents`, research preview) when you use a third-party provider or gateway. Left unset, summaries use the provider's model for background tasks, whether that provider is Amazon Bedrock, Google Cloud's Agent Platform, Microsoft Foundry, or your gateway. Every end-of-turn summary and every mid-turn rewrite is one short request through your normal provider. It is billed and handled under the same data usage terms as the session it describes.